Android-MCP, an MCP server for Android devices listed in the Claude marketplace, requires UV, which its listing describes as a fast Python package manager. The listing gives this command for installing UV:

```
curl -LsSf https://astral.sh/uv/install.sh | sh
```

For detailed installation instructions, it points readers to the UV documentation at https://github.com/astral-sh/uv.